**Rules for a plugin's name and description in claude-for-legal**

A plugin name in the `claude-for-legal` marketplace must be unique and must match the regular expression `^[a-z0-9][a-z0-9-]{1,63}$`. Its `description` has to run between 10 and 2000 characters and cannot begin or end with whitespace. Neither field may carry hidden Unicode characters like bidi controls or zero-width characters. These requirements are inherited from `claude-plugins-official`, where they are numbered marketplace invariants: uniqueness is I2, the description limits are I3, the hidden-Unicode ban is I10, and the name pattern is I11.